**Isn't there only one version of Claude's web search tool?**

*I've always sent `web_search_20250305` to the Claude API. A colleague's code has a different date on the end. Typo?*

It's probably a newer version. The web search tool comes in three, chosen through the tool's `type` value:

- `web_search_20250305` performs basic web search.
- `web_search_20260209` introduces dynamic filtering, where Claude writes and executes code that trims search results before they enter its context window.
- `web_search_20260318` adds control over response inclusion, meant for agentic workflows.

Dynamic filtering is part of `web_search_20260209` and every later version, so `web_search_20260318` has it too. That feature works with Claude 4.6 and later models and with Claude Mythos Preview. Your existing string remains a valid choice when basic search is what you want.